**`session.start` reruns before Claude Code v2.1.292**

The `session.start` hook of a Claude Code mod runs again whenever the mod's module loads as a fresh copy, for instance after the hooks worker thread crashed and was replaced. Before v2.1.292, a `$.prompt.submit`, `$.command.run`, or `$.agent.spawn` call in that hook ran a second time. The prompt was then submitted twice, the command run twice, or the subagent started twice. In v2.1.292 and later, the call resolves with the result of its first run.